**Fable and Mythos support for compaction?**

*Running `claude-mythos-preview` and `claude-fable-5-1`. Can either return a conversation summary on request?*

Both can. On-demand compaction is a beta Claude API feature in which you send `"compaction": {"type": "summarize"}` with the `compact-2026-09-04` header and receive a summary block instead of a reply. Seven Fable and Mythos models support it:

- **Fable:** `claude-fable-5`, `claude-fable-5-1`, `claude-fable-5-2`
- **Mythos:** `claude-mythos-preview`, `claude-mythos-5`, `claude-mythos-5-1`, `claude-mythos-5-2`

Support is not limited to these two families; a number of Opus, Sonnet and Haiku models have it too, `claude-opus-5-6` among them. For a programmatic check, request the model from the Models API with the beta header and read `capabilities.compaction`.